**The Batch API can refuse new batches**

The Claude Batch API (`/v1/messages/batches`) refuses new batches for some organizations in two situations: when the organization is under Enterprise Frontier Safeguards zero data retention (EFS ZDR, in beta), or when it has Anthropic Human Review turned off. The refusal affects some organizations, not all of them. Batch processing is also ineligible for Legacy ZDR, EFS ZDR and HIPAA readiness.